**I'm updating my TypeScript request types for stateless MCP. Where in the JSON-RPC payload does the protocol version go, and what is the key called?**

It goes in the request's `_meta` field, under the key `"io.modelcontextprotocol/protocolVersion"`. SEP-2575 ("Make MCP Stateless", created 2025-06-18) says the Model Context Protocol version MUST be embedded directly in `_meta`, and it adds a required string field to `RequestMetaObject` next to the optional `progressToken`:

```ts
export interface RequestMetaObject extends MetaObject {
  progressToken?: ProgressToken;
  "io.modelcontextprotocol/protocolVersion": string;
}
```

The snippet shows only the version change, and the proposal introduces further per-request fields (clientInfo, clientCapabilities, logLevel) separately. On HTTP, the value MUST match the `MCP-Protocol-Version` header. The SEP is a Final, historical record, and the current MCP specification is authoritative.